Easy downstream processing is the stated goal behind the output format of a Claude Code plugin that searches, extracts, crawls and researches the web. So that later steps can handle what comes back, results are structured as JSON. That description appears in the Claude marketplace listing for Tavily, the plugin whose skills run on the Tavily CLI (command-line interface).